`StreamEvents` appears twice in the Go SDK for Managed Agents (beta), once for session events and once for the events of a session thread. The name `Stream` is not used in Go, even though Python and TypeScript call the matching method `stream`.

```go
client.Beta.Sessions.Events.StreamEvents          // session events
client.Beta.Sessions.Threads.Events.StreamEvents  // thread events
```